**Troubleshooting: adding a custom skill to Claude**

Custom skills teach Claude your own workflows and are uploaded as ZIP files in Customize > Skills. Find the symptom that matches yours.

**The Skills section is missing, or skills look greyed out.**
Skills need the code execution environment to function, so code execution may be disabled. On Free, Pro, Max, and Ultra plans, enable it in Settings > Capabilities. On Team and Enterprise plans, it is set in Organization settings > Plugins & skills in the "Policy" tab, so check with your organization's Owner.

**There is no option to create or upload a skill.**
On Team and Enterprise plans, an organization owner can turn off skill creation through the User-created skills setting. On Enterprise plans with custom roles, your role may instead lack the Create skills capability. Skills your owner has provisioned remain available to enable and use. Contact the owner if you need to create your own.

**The upload fails.**
Check the common causes:

- The ZIP file exceeds size limits.
- The skill folder's name doesn't match the skill name.
- The required skill.md file is missing.
- The skill name or description contains invalid characters.

**The skill uploaded but can't run.**
If you are on the Enterprise plan and your organization has skill scanning turned on, each third-party skill you upload or edit is checked for malicious content before it can run. Most scans finish in about one to two minutes. A skill that gets blocked stays unusable until you fix the flagged content and upload it again.